**The connection form keeps coming back**

Noor, a sales manager, sends Claude a message in PowerPoint and sees the connection form instead of an answer. Her company's gateway takes ID tokens through Microsoft sign-in, which connects the Claude for Microsoft 365 add-in with her Office work account.

An ID token lasts about an hour, and Office can keep returning it after it expires. The add-in waits up to 30 minutes for a new one. A member who opens the add-in or sends a message in that time sees the connection form and may not be able to connect until Office issues a new token. The message isn't sent. If Noor keeps the add-in open, its text is usually back in the message box after she connects.

Her admin, who manages the add-in from the Enterprise Admin Console, should use an access token for the gateway if possible.